# Code review: which ID goes first in nested beta organization methods

The pull request adds an admin script written with the Anthropic TypeScript SDK. It calls several nested beta resources under `client.beta.organization`.

```ts
const org = client.beta.organization;

await org.telemetryDestinations.workspaces.list(destinationID, { ...a });
await org.telemetryDestinations.workspaces.add(destinationID, { ...b });    // line 2
await org.telemetryDestinations.workspaces.remove(destinationID, { ...c }); // line 3
await org.connectorRequests.requesters.list(directoryConnectorID, { ...d });
await org.apps.projectTagKeys.values.create(projectTagKeyID, { ...e });
await org.apps.projects.tags.update(projectTagKeyID, { ...f });             // line 6
```

**Line 1 is correct.** Listing a telemetry destination's workspaces starts from the destination ID. The request is GET /v1/organizations/telemetry_destinations/{destination_id}/workspaces, and the result is `BetaTelemetryDestinationWorkspacesPageCursor`.

**Lines 2 and 3 need a fix.** The signatures are `add(workspaceID, { ...params })` and `remove(workspaceID, { ...params })`, so the leading argument must be the workspace ID. Both reach /v1/organizations/telemetry_destinations/{destination_id}/workspaces/{workspace_id}. `add` is a POST returning `BetaTelemetryDestinationWorkspace`, and `remove` is a DELETE returning `BetaDeletedTelemetryDestinationWorkspace`.

**Line 4 can stay.** A connector request's requesters are looked up by directory connector ID through GET /v1/organizations/connector_requests/{directory_connector_id}/requesters, which yields `BetaConnectorRequestRequestersPageCursor`.

**Line 5 is fine too.** Creating a value under a project tag key is a POST to /v1/organizations/apps/project_tag_keys/{project_tag_key_id}/values that returns `BetaProjectTagValue`. The companion `values.list(projectTagKeyID, { ...params })` is a GET on that path and returns `BetaProjectTagValuesPageCursor`.

**Line 6 passes the wrong ID.** A project's tags are addressed by the Claude project ID, so write `update(claudeProjectID, { ...f })`. It posts to /v1/organizations/apps/projects/{claude_project_id}/tags. `retrieve(claudeProjectID, { ...params })` reads the same path with GET, and both return `BetaProjectTags`.